On his first day in a genomics group, a rotation student is told to get the lab's life sciences add-on for Claude running. He doesn't know what to type, or how to find out what it offers once it's in place.

The add-on is Anthropic's Bio-Research plugin, and getting started takes two commands:

```bash
# Install the plugin
/install anthropics/knowledge-work-plugins bio-research

# Run the start command to see available tools
/start
```

The first command names the GitHub repository, `anthropics/knowledge-work-plugins`, followed by the plugin, `bio-research`. The second, `/start`, is run after installation and shows the available tools. That listing is useful because the plugin packages 11 MCP server integrations (its data sources and tools) along with 5 analysis skills.